A science journalist is writing about AI tools for biologists and refuses to repeat vague claims of accuracy. He asks which standard tests a particular research agent has been measured on and how it scored.

For Biomni, the biomedical AI agent that Stanford researchers built on Claude, Anthropic's case study reports two kinds of benchmark result. A benchmark is a fixed set of tasks used to compare performance. On the LAB-bench DbQA and SeqQA benchmarks, Biomni with Claude achieved human-level performance. On Humanity's Last Exam and on 8 biomedical tasks, it reached state-of-the-art performance. His article should attribute these results to Anthropic's case study and keep the two labels separate: "human-level" for the two LAB-bench tests, and "state-of-the-art" for Humanity's Last Exam and the 8 tasks.